# Anthropic's stated role in Claude for Financial Advisors

Claude for Financial Advisors is a plugin of workflows for Claude Cowork. Its README includes a disclosure, titled "Important Information: For Financial Professional Use Only", in which Anthropic defines what it offers and what it does not.

The positive definition is short. Anthropic provides the plugin as an AI-powered technology service to help financial professionals with research, analysis, information retrieval and issue identification, and with preparing drafts, summaries, presentations and other work product. The intended users are only firms and financial professionals that are appropriately licensed, registered, authorized or approved.

Three sets of limits follow. The first concerns status: Anthropic says it is a technology provider only. It is not acting as, or holding itself out as, an investment adviser, broker-dealer, bank, lender, fiduciary, insurance intermediary, payment services provider or other regulated financial services provider.

The second concerns the plugin, which supports professional workflows but does not provide investment advice, personalized recommendations, suitability determinations, portfolio allocations, target prices or rankings. Nor does it provide recommendations regarding any security, investment, financial product, transaction, counterparty or strategy.

Conduct is the subject of the third. By the disclosure's account, Anthropic does not make investment decisions or act on behalf of clients or users. It does not monitor accounts, portfolios, holdings, customers or market activity, exercise discretion or authority over any account or transaction, facilitate or execute transactions, or provide ongoing portfolio management or advisory services. When outputs are generated, Anthropic does not consider any person's financial circumstances, investment objectives, risk tolerance, tax status or other personal characteristics.